Lyft saved millions of dollars by using Claude in customer support and put the money back into its support agents. Elyse Hovanesian, Lyft's Product Lead for AI in Support, said: "Through using Claude, we've saved millions, which we have reinvested in upskilling our customer support agents." She also said that Lyft empowered its agents to focus on the more complex issues that require human care.